The error `MCP server URL host "{host}" is not allowed` comes from self-hosted Claude Managed Agents with status `400`. It is returned when you save an agent whose Model Context Protocol (MCP) server URL points to a host that isn't on the server's allowlist. That allowlist is `mcp.allowed_hostnames` in the settings file, so add the host there and apply the change before saving the agent.